On her first day with a video meeting library, Mei, a build engineer, adds its headers to a Visual Studio project and gets a wall of compiler complaints before any of her own code runs. She also needs to build from a git bash terminal.

The guide for her case is `troubleshooting/build-errors.md` in the `zoom-meeting-sdk-windows` skill, part of the partner-built Zoom plugin in the GitHub repository anthropics/knowledge-work-plugins. It deals with Zoom Windows Meeting SDK header dependency issues and the required include order. The skill names `uint32_t` and `AudioType` as examples of these dependencies and lists build errors among its most critical issues from real debugging.

The same guide covers MSBuild, including running it from git bash, at `troubleshooting/build-errors.md#msbuild-command-pattern`. Abstract class errors are handled elsewhere, in `references/interface-methods.md`, and linker errors in `troubleshooting/common-issues.md`.